A program director planned to have two architects write the acceptance criteria for an inventory system's modernization, then show reviewers the finished changes months later.

Anthropic's forward deployed engineers advise a different order in "How to prepare for AI-driven code modernization projects." Those criteria form the certificate, the conditions every change must meet, and the article says: "Write the certificate with the people who will review and promote changes into production." It also says to bring in the developers, user groups, and business leads who depend on the codebase while the certificate and the agentic workflow are still being designed.

The authors give two reasons. These people's expertise shapes what the certificate measures, and their early involvement is what earns their buy-in when changes reach review. For the director, that means inviting the reviewers, the warehouse users and the operations lead during design.